**How to Plan an Etsy Sale with Sale & Profit Check for Etsy**

Sale & Profit Check for Etsy, a plugin in the Claude marketplace, is built for the stage before a sale starts. An Etsy seller enters a discount and learns what every listing would earn after Etsy fees and the seller's costs, which listings would lose money, and how far the discount can be pushed. Three of the plugin's skills, each suited to a specific kind of request, cover the planning of a sale. One workable order follows.

1. **Pick a moment.** Ask when to run a sale, or ask for a sale plan. The choose-sale-dates skill is meant for these requests. It shows the next good moments for an Etsy sale, such as Black Friday or Mother's Day. If a discount percentage is already planned, the skill checks the profit for it.

2. **Find the ceiling.** Decide what profit or margin (profit as a share of price) a listing has to keep. The find-discount-limit skill finds the largest discount that still preserves it. This skill is also intended for a seller who wants to know the lowest price they can accept or where break-even lies for a sale.

3. **Test the discount.** Before running the sale, Black Friday promotion or coupon, use check-sale-profit. It checks what the sale or discount does to profit after Etsy fees and costs, and it can do so for a single listing or for many.